A monitoring script for a Claude Managed Agents self-hosted environment belongs somewhere other than the worker host. The script's calls to the work `stats` and `stop` endpoints (beta header `managed-agents-2026-04-01`) need an API key whose scope is the whole organization. Agent tool calls such as bash run on your infrastructure in a self-hosted setup, and that credential is exposed to them if the worker host has `ANTHROPIC_API_KEY` set.